**Exceptions to automatic MCP backgrounding in Claude Code**

Automatic backgrounding, which turns a Model Context Protocol (MCP) tool call into a background task after two minutes, skips four kinds of call in Claude Code:

- Calls from subagents, apart from an MCP task in the cloud (an MCP task is a long job that the server runs itself)
- Calls to IDE servers
- Calls in non-interactive mode (`claude -p`), unless `CLAUDE_AUTO_BACKGROUND_TASKS` is set to `1`
- Calls with an open elicitation dialog, the prompt that asks you for input, until you close it